To document its setup, a drone-survey company wants a script that prints every configured integration into a wiki page. The developer plans to add hand-written filtering so that no secret value gets pasted there.

On Claude Platform on AWS, a role holding the `Get*` and `List*` IAM wildcards, for instance through the `AnthropicReadOnlyAccess` managed policy, sees these settings but never receives their secret parts:

- Each vault is readable, but its credential secrets are not.
- Each webhook is readable, but its signing secret is not.
- Registered encryption keys show their ARNs and metadata, never key material.
- The organization's telemetry destinations are visible, without their header values.

So the script can list what exists, and it cannot be used to back up or recover those secrets. The same wildcards do expose content such as file contents and batch results in every workspace, so a custom policy naming specific actions is the tighter choice.